Checking whether a response block is text and getting hold of that text happen in one step in C#. The Anthropic C# SDK offers a method that returns true or false and fills an `out` variable, so an `if` statement can guard the read of `.Text`. That method is `TryPickText`, called on each block of a Claude API reply's `Content`.

```csharp
var message = await client.Messages.Create(new MessageCreateParams
{
    Model = Model.ClaudeOpus5_6,
    MaxTokens = 1000,
    Messages = [new UserMessageParam { Content = "Define photosynthesis." }],
});

foreach (var block in message.Content)
{
    if (block.TryPickText(out var textBlock))
        Console.WriteLine(textBlock.Text);
}
```